**Q: Zoom gave me both an SDK Key and an API Key for cobrowsing. Which one goes where?**

They do different jobs in the Zoom Cobrowse SDK. The SDK Key is used in two places: the CDN URL that loads the SDK, and the `app_key` claim of the JSON Web Token (JWT) that authenticates customers and agents. The API Key is for REST API calls, which are optional. In the customer example from the Zoom plugin's get-started guide (anthropics/knowledge-work-plugins), the SDK Key is inserted into the script URL like this:

```javascript
loadJs(`https://us01-zcb.zoom.us/static/resource/sdk/${ZOOM_SDK_KEY}/js/2.13.2`);
```

In the JWT payload, the matching line is `"app_key": "YOUR_SDK_KEY"`, which takes the SDK Key and not the API Key.